**Q: I'd like to pass the patents from our fto-triage memo around the wider product team. Any reason not to?**

Yes. The fto-triage skill in the ip-legal plugin of Anthropic's claude-for-legal repository says not to discuss specific patents surfaced by the triage outside privileged channels. Its reasoning is that reading the freedom-to-operate triage is reading something about patents, and that can, in some circumstances, factor into a later willfulness analysis. The skill states that willful infringement triples damages under 35 U.S.C. § 284. The willfulness concern is one reason the output is marked as privileged when a lawyer is using it, and why the version for non-lawyers is framed as research to take to counsel.